Kenji is browsing entries from the official MCP Registry, looking for the best-rated Model Context Protocol (MCP) server for note-taking. He finds names, descriptions and install details, but nothing that tells him which one people like.

That absence is by design. The metadata in the MCP Registry, which is currently in preview, is deliberately unopinionated. The registry is intended to be consumed primarily by downstream aggregators, such as MCP server marketplaces, which take its metadata and build on top of it. An aggregator can provide curation or extra metadata such as community ratings. For a recommendation, Kenji should look at a marketplace that adds those things. For a developer building a marketplace, curation and ratings are the layer that they would supply.